If a gateway in front of Claude Code returns status 400 or 422, Claude Code sends the request again with one feature left out. This retry was part of a change in version 2.1.304, released on October 19, 2026, which switched that feature on by default for sessions using a custom `ANTHROPIC_BASE_URL`. The feature enabled by default, and dropped on the retry, is tool search.